Kwame is adding a live media feed to a Windows video tool for a sports coaching company. During testing the feed sometimes stops, and his log shows neither the moment its state changed nor why it broke.

In the Zoom Video SDK for Windows, RTMS stands for Real-Time Media Streams, and `IZoomVideoSDKDelegate`, the SDK's event callback interface, has two methods for it. `onRealTimeMediaStreamsStatus` is called when RTMS status changes and receives a `RealTimeMediaStreamsStatus`. `onRealTimeMediaStreamsFail` is called when RTMS fails and receives a `RealTimeMediaStreamsFailReason`.

```cpp
void onRealTimeMediaStreamsStatus(RealTimeMediaStreamsStatus status) override {
    // Called when RTMS status changes
}

void onRealTimeMediaStreamsFail(RealTimeMediaStreamsFailReason failReason) override {
    // Called when RTMS fails
}
```

Kwame had left both bodies empty, which satisfies the rule that every delegate method must be implemented but records nothing. He now logs `status` in the first and `failReason` in the second. The Zoom plugin's delegate reference lists RTMS among the additions in SDK v2.4.x.